**Picking a service for two kinds of nightly jobs**

*We run two overnight Claude batch jobs from Go. One is plain summarization, and the other is about to depend on a feature that's still in beta. How do I decide which part of the client each job should call?*

Decide by asking whether the message batch needs a beta feature. The job that does goes through `client.Beta.Messages.Batches` in the Claude Go SDK, and the plain summarization job can stay on `client.Messages.Batches`.

Moving the beta job also means changing its types. Use the `Beta`-prefixed twin of every batch type with the beta service: `MessageBatchNewParams` becomes `BetaMessageBatchNewParams`, `MessageBatchGetParams` becomes `BetaMessageBatchGetParams`, and so on through the request and result types. You name the beta itself in the `Betas` field, which `BetaMessageBatchNewParams` carries.